**Q: Buy side here. What does the PubMatic connector for Claude do for campaigns and fees?**

With a PubMatic Buyer or Activate Advertiser account, the PubMatic MCP connector for Claude offers a capability for each. Fee transparency gives you advertiser fee transparency. Campaign and media-buy management lets you create, update, and monitor Activate media buys, and it also lets you set up brand lift studies. You make these requests to Claude in natural language after connecting your PubMatic account. Both capabilities are listed for the Buyer or Activate Advertiser account type, and the connector shows only the tools that the authenticated account is entitled to.